A developer at a freight brokerage had a script that clicked fixed screen coordinates in an old desktop booking program, and it failed whenever a window moved. She wanted something that could look at the screen and operate the program as a clerk would.

Computer use matches that description. It is a beta feature included in Anthropic's new Claude models, and it lets a developer direct Claude to work a computer the way a person does. Claude interprets what the screen shows, moves the cursor, clicks, and enters text, which are the actions her booking task consists of.

Two conditions apply. The feature is currently offered only to Anthropic's commercial customers through the Anthropic API, and a developer has to build and enable it. In her case, she is the one who would do that work.